**Files to exclude from the application-data directory**

The application-data directory of Claude Desktop on third-party (3P) is copied to a new device without these entries:

- `ccd-session-secrets/`, `spaces-present/*/*/link-key`, `ccd-environment-config.json`, and `cowork-enabled-cli-ops.json`, which the app recreates when needed
- `plugin-mcp-auth/` and `connectors/*/plugin-mcp/`, which hold plugin server sign-ins on Windows and Linux; the user signs in again
- any `host-creds-*.json` file, which an earlier version can leave behind
- any `reset-app-data` file, which makes the app delete chats and other data at its next launch

If any were copied, quit Claude Desktop on the new device, then delete them.